Anyone holding a key that can read your organization's Compliance API Activity Feed can also read your full Access Transparency transparency log, a beta feature that records access events in tamper-evident form. This applies to keys of the organization and keys of its parent, and it extends to the event fields inside the log's entry bundles (its raw leaf data). Anthropic defines no separate permission for the log, so no additional grant is needed. The credential for both surfaces is a Compliance Access Key carrying the `read:compliance_activities` scope.